**Q: Claude Security's CI reviews mask any credentials it finds in our code, and a clean review means we have no vulnerabilities. Right on both?**

Neither holds. With the Claude Security GitHub Action, masking is a model's best effort, not a guarantee. A credential from your scanned code can appear in any of four places: the pull request review, the job summary, a code scanning upload, or a report handed to a second job. The last one matters with `suggest_patches: later`, where the report can travel as an artifact that anyone able to read the repository can download.

On the second point, Anthropic's wording is direct: "A clean review is not proof of absence." A review with nothing in it does not establish that the code is free of vulnerabilities.